**Our triage script pulls text out of `request.messages` in every Transcript. Will that work for Claude Managed Agents traffic too?**

No, skip that field for those messages. In Enterprise Frontier Safeguards (beta), a Transcript is the JSON copy of one message in a Safety Case. When the message came from a Claude Managed Agents session, `request.messages` contains placeholder text, and its wording can change, so it shouldn't be parsed.

Three other values differ for these Transcripts. `request.model` is `claude-managed-agents`, `response` is `null`, and `request.metadata.user_id` holds the session's ID, which looks like `sesn_...`, instead of your own user ID. A script that looks that value up in your user table won't be looking up a user.